**`New`, `Get` and `Update` on `client.Beta.Bedrock.Sessions`**

`client.Beta.Bedrock.Sessions.New` creates a session with POST /v1/sessions. Its siblings in this beta resource of the Anthropic Go SDK work on an existing `sessionID`: `Get` calls GET /v1/sessions/{session_id}, and `Update` calls POST /v1/sessions/{session_id}. All three return `*anthropic.BetaManagedAgentsBedrockSession` and an `error`, and each has a params type of its own.

```go
client.Beta.Bedrock.Sessions.New(ctx context.Context, params anthropic.BetaBedrockSessionNewParams) (*anthropic.BetaManagedAgentsBedrockSession, error)
client.Beta.Bedrock.Sessions.Get(ctx context.Context, sessionID string, query anthropic.BetaBedrockSessionGetParams) (*anthropic.BetaManagedAgentsBedrockSession, error)
client.Beta.Bedrock.Sessions.Update(ctx context.Context, sessionID string, params anthropic.BetaBedrockSessionUpdateParams) (*anthropic.BetaManagedAgentsBedrockSession, error)
```